**Q: I keep one constant, `platform-efs-attestation-2026-11-05`, for all my EFS calls. Same beta value when linking the Bedrock project in Python?**

It's a different one. That value is for creating the Enterprise Frontier Safeguards (EFS) user profile. Linking an Amazon Bedrock project to the profile uses `user-profiles-bedrock-workspaces-2026-10-21`. The Anthropic SDK has no method for this endpoint, so send a custom request with an Organization Admin's credential:

```python
import os

import anthropic

client = anthropic.Anthropic()

profile_id = "uprof_011CZkZCu8hGbp5mYRQgUmz9"

link = client.post(
    f"/v1/user_profiles/{profile_id}/providers/aws/bedrock_workspaces",
    cast_to=object,
    body={
        "workspace_arn": "arn:aws:bedrock:us-east-1:123456789012:project/proj_abc123def456",
        "application_token": os.environ["APPLICATION_TOKEN"],
    },
    options={
        "headers": {"anthropic-beta": "user-profiles-bedrock-workspaces-2026-10-21"},
    },
)
```

`APPLICATION_TOKEN` holds the project's application token from AWS. Success returns an ID starting with `bewo_`.